Animated GIFs contribute only their first frame when used as image input to the Claude API; later frames are not used. The GIF and a PNG of that first frame count as the same number of input tokens. Anthropic relied on this in its Claude Sonnet 5.5 cache duration runs on September 24, 2026, where the triage job's one animated GIF was sent as a PNG of its first frame without changing the input token count relative to the Claude Sonnet 5 runs.